A developer reviewing sample conversations from an advisor workflow sees a closing message that politely asks the advisor to summarize the last meeting by hand, and nothing else about the file. It looks fine, and the advisor didn't complain. Under the estate-and-tax-brief skill in Anthropic's Claude for Financial Advisors plugin, this close is still incomplete if it never asked whether to convert the markdown brief to .docx or .pdf.

The skill names this case directly: "A close that asks for the manual recap and drops the format question is a miss the advisor won't notice, because they don't know it was owed." Since the advisor has no way to spot the gap, the instruction puts the burden on Claude to ask all three closing items: the directions to go deeper, the format question, and the questions about missing sources.